**How the Snowflake SQL API reports a failed statement**

A statement can fail even though the HTTP call that carried it was valid: the SQL may have a syntax error, refer to a missing object, or touch a table without permission. In those cases the details are in `message` and `sqlState`, which a caller should inspect rather than resending blindly. Per the snowflake-api skill in Anthropic's claude-tag-plugins repository, the Snowflake SQL API v2 signals this situation with status `422 Unprocessable Entity`.